A new hire in a fabrication shop's front office has an inquiry record whose quantities and materials look complete, but nothing shows where in the customer's package each value came from. She asks Claude to price it and wants to know why it stops.

The quote-build skill in the Claude for Manufacturing plugin tells Claude to block on missing provenance. The intake form, the record of the customer's inquiry, is expected to carry `field_sources`, the provenance of its fields. Where `field_sources` is absent from the form, Claude blocks the quote.

The skill gives its reason directly. Without provenance, the estimator cannot verify a number against the package, and a quote built on an unsourced field is a quote no one can defend. A form that looks complete is therefore still blocked when `field_sources` is missing.